A woman who runs a small online furniture shop gets the same questions every day, some through the chat box on her website, some on WhatsApp and some on Instagram. Her two support staff cannot answer them all quickly, and she worries that automated replies would not sound like her shop.

Chatbase is built for this kind of problem. It is an AI-driven customer support platform that uses Claude, Anthropic's AI model, to help businesses give instant, personalized support across web chat, WhatsApp, Slack and Instagram. A customer service team uses it to automate routine inquiries while keeping its brand voice and professional standards. For the shop owner, that means the repeated questions on her three channels fall within what one platform is designed to handle.